**Full access** is a value of the Claude Tag setting **How should Claude work in channels with guests**. Under it, a channel that includes a Slack guest can get a Federated agent access connection from a bundle attached in any of three places: the channel, its workspace, or the **Slack** page. This holds for channels outside Slack Connect that aren't shared across workspaces in an Enterprise Grid. A channel rule isn't enough.